A consultant moves between client repositories and keeps a list of favorite plugins switched on in her personal Claude Code settings. In one client's project, a plugin from that list isn't fetched when Claude Code starts, although she expected it to arrive by itself.

Claude Code 2.1.349 (December 16, 2026) changed startup to stop downloading a plugin from your own `enabledPlugins` in two cases. The first is when only the project declares the plugin's marketplace, the place the plugin is downloaded from. The second is when the project sets custom environment variables. Her client's project sets such variables, and either case alone is enough.

The fix is an explicit install. She runs `claude plugin install` for that plugin instead of relying on the download at startup.